# Worked example: sorting event RSVPs in Ruby

A venue receives free-form replies to invitations and wants three values from each: the guest's name, the meal choice, and whether the guest is coming. JSON outputs, the structured outputs feature that fixes the format of Claude's response, supply them. This example uses the Claude Ruby SDK with Claude Opus 5.6.

```ruby
client = Anthropic::Client.new

class Rsvp < Anthropic::BaseModel
  required :guest_name, String
  required :meal, String
  required :attending, Anthropic::Boolean
end

message = client.messages.create(
  model: Anthropic::Model::CLAUDE_OPUS_5_6,
  max_tokens: 1024,
  messages: [{
    role: "user",
    content: "Extract the RSVP: Dana Ruiz here, count me in, fish please."
  }],
  output_config: { format: Rsvp }
)

puts message.parsed_output
```

`Rsvp` is the schema. It inherits from `Anthropic::BaseModel`, and each `required` line pairs a field name with a type. Text fields take `String`, while the yes-or-no field takes `Anthropic::Boolean`.

The request goes through `client.messages.create`, with the class itself as the value of `format` inside `output_config`. The SDK derives a JSON schema from the class and transforms it, and the parsed result arrives in `message.parsed_output` as a typed Ruby object.

The listing skips one step that production code needs. A refusal, or reaching the token limit, can end Claude's response early, so the handler should look at the stop reason before it relies on the JSON.

The venue's usage report will show slightly more input tokens than the invitation replies alone explain. Claude automatically receives an additional system prompt that explains the output format, and those tokens cost the same as any other system prompt. There is also a billing exception to plan for: in the rare case when Claude isn't able to match the schema, the request might still be billed.